**I set `CLAUDE_CODE_AUTO_MODE_MODEL` and Claude Code seems to be ignoring it. Is my config broken?**

Possibly not. The variable (Claude Code v2.1.302 or later) chooses the auto mode classifier model, but two situations bypass it and need no fix.

Check `/status` first. If **Auto mode server** shows **Enabled**, the server is checking your actions through server-side review, which is expected. For actions the server skips, keep going through the other causes. Next, look at the debug log: if it reports an Anthropic-configured classifier model, that model is doing the checking.

If neither applies, the remaining causes do call for a change: a model policy that excludes your model, a model Claude Code doesn't accept as classifier, or a provider that can't serve it.